**The transcript shows Claude using a tool, so where's the tool's schema? And which flag turns on the thinking blocks?**

Neither is part of a Compliance API session transcript. Transcripts carry user prompts, assistant responses, and tool activity only, and thinking blocks aren't included. The distinction that tripped you up is between activity and configuration. Tool activity from the session is there, while tool definitions and MCP server configuration are left out. That omission applies equally to local transcripts (sessions on users' machines) and remote transcripts (sessions in the cloud), so switching to the other set of session endpoints won't surface them.